**Giving small details enough visual tokens**

Small labels and thin lines become readable to Claude when they occupy more visual tokens. Two rules follow for anyone building magnification. Cut the region out of the full-resolution file and not the reduced copy, and enlarge the result until it fills the model's image budget. In one example, a 1325x233px region of a chart was returned at 2576x453px. Both rules are part of the zoom-tool pattern in the Claude Cookbook, whose code keeps the original alongside the pre-resized view for this purpose.